**`org:admin` stops short of some organization changes**

`org:admin` lets the Anthropic Terraform provider manage organization resources on the Claude API, including service accounts, federation issuers and federation rules. A few changes still sit beyond it and have to be made in the Claude Console. One example is managing a federation rule that grants the `org:admin` scope itself. Holding the scope through a federation profile or through a login with `--scope org:admin` makes no difference to this limit.